A legal operations manager chose the short setup for Anthropic's corporate-legal plugin last month. Now she has time to enter her team's real preferences and asks whether she can go back and give fuller answers.

She can, at any time. The plugin's cold-start-interview skill offers two commands after a quick setup. To do the whole interview, she runs:

```
/corporate-legal:cold-start-interview --full
```

To redo only one part of it, she runs the following, replacing the placeholder with the part she wants:

```
/corporate-legal:cold-start-interview --redo <section>
```

The quick path asks only about role, practice setting, integrations and active modules, and leaves `[DEFAULT]` markers on everything else in the config. The `--full` option suits her if many of those defaults need replacing, while `--redo` suits a single area that needs another pass.